**I typed `tool_use.input` as an object in my schema for Compliance API local session transcripts, and validation fails. Which fields does each block really have?**

`input` is a JSON-encoded string on this Claude Enterprise endpoint, so change that type. The three block shapes are:

- `text`: `text`, `truncated`
- `tool_use`: `id`, `name`, `input`, `truncated`
- `tool_result`: `tool_use_id`, `name`, `is_error`, `content` (an array of `text` entries), `truncated`

```json
{
  "type": "tool_use",
  "id": "toolu_01AbCdEfGhIjKlMnOpQrSt",
  "name": "Read",
  "input": "{\"file_path\":\"tests/auth_test.py\"}",
  "truncated": false
}
```

MCP tool calls and results are normalized into the same `tool_use` and `tool_result` shapes, as are most server tool calls and results. Any other block type shows up as a `[<block type> content not shown]` placeholder, such as `[image content not shown]`.